Shared skills and self-uploaded skills in the Claude apps aren't reviewed by Anthropic. A skill is a directory of instructions, scripts, and resources, and its instructions and any scripts it carries run as part of your conversation with Claude. Before using a skill that someone shared with you or that you uploaded yourself in claude.ai or the Claude desktop app, open it and read its `SKILL.md`, the file that sets its activation and instructions, along with its other files.